**Q: I parse the JSON output of `claude -p`. When I use `CLAUDE_CODE_DROP_UNAVAILABLE_DEFERRED_TOOL=1` to discard a deferred call whose tool is missing, what results and exit code should my parser expect?**

Expect two results when you resume Claude Code with a prompt. The first has `stop_reason: "tool_deferred_unavailable"` and an empty `result` field. The second carries Claude's answer to your prompt. The run exits with code 0 unless that answer is an error.

Resuming with the variable set and no prompt is a separate case. Claude Code still drops the pending call, the one your `PreToolUse` hook paused with `"defer"`, but the run exits with code 1. In that no-prompt case, an exit code of 1 doesn't mean the call is still pending.